An AWS account named "misc-prod" turns up in the list that a pet-supply retailer's developer is entering into Anthropic's application. He can't remember whether it runs the staff restocking assistant or the product Q&A that shoppers use, and the form wants to know which kind of use it is.

He is linking a cloud account in the Enterprise Frontier Safeguards (EFS, in beta) application. When an account is linked, the Verification Portal, Anthropic's site for applying to programs, can ask whether it is for internal use or customer use. A guess is costly here, because changing the answer later can take a support request. He asks the cloud admins what actually runs in "misc-prod", and selects internal use or customer use only after they confirm.